**Worked example: credentials, gateway headers and model limits in Claude Code**

A company has two groups using Claude Code. One connects with Bedrock credentials, the other goes through a gateway that expects rotating HTTP headers. The platform team also wants firm control over model versions.

For the Bedrock group, Claude Code offers two keys that run a command of your own. When the credentials in `.aws` expire and a command exists to renew them, `awsAuthRefresh` is the match. When a command instead outputs the credentials as JSON, `awsCredentialExport` supplies them to Claude Code. Either key may go in a user, project, local or managed settings file, so the group can commit it to the repository's `.claude/settings.json`.

The gateway group cannot do the same. `customHeadersHelper` generates the rotating headers with their command, but it is accepted only in user settings (`~/.claude/settings.json`) or in managed settings, the ones the organization deploys. Either each developer adds it personally, or the platform team deploys it.

Model limits need managed settings. The team already restricts selectable models with `availableModels`. Adding `availableModelsMatch` makes each model ID entry in that list permit the named version and nothing else. To rule out one particular model, they add it to `deniedModels`, which blocks it even if `availableModels` would permit it. Neither of these two keys works outside managed settings.

| Need | Key | Where |
| :- | :- | :- |
| Renew expired `.aws` credentials | `awsAuthRefresh` | Any file |
| Credentials as JSON | `awsCredentialExport` | Any file |
| Rotating gateway headers | `customHeadersHelper` | User or managed |
| Exact versions, blocked models | `availableModelsMatch`, `deniedModels` | Managed |